# How telemetry leaves a Claude Agent SDK application

An agent in production raises four recurring questions: which tools it called, how long each model request took, how many tokens it spent, and where it failed. The Claude Agent SDK answers them by exporting OpenTelemetry data in three forms: traces, metrics and log events. The destination can be any backend that accepts the OpenTelemetry Protocol (OTLP), which includes hosted observability platforms and self-hosted collectors.

The SDK library itself produces none of this telemetry. In both Python and TypeScript, the Agent SDK starts the Claude Code CLI as a child process and communicates with it over a local pipe. OpenTelemetry instrumentation is built into that CLI, which records spans around model requests and tool executions, emits token and cost counters, and emits structured log events for prompts and tool results. The SDK passes configuration through to the CLI process, and the CLI exports directly to the collector.

Two consequences follow from this arrangement.

The first concerns naming. An Agent SDK application emits the same metric names, event names and attributes as Claude Code, because the same CLI is doing the work. The Claude Code Monitoring reference is therefore the place to look them up.

The second concerns configuration, which travels as environment variables. The child process inherits the application's environment by default, so variables set in a shell profile, Dockerfile, Kubernetes manifest or orchestrator before startup reach every `query()` call without a code change. This is the recommended approach for production deployments.

Export requires `CLAUDE_CODE_ENABLE_TELEMETRY=1` together with at least one exporter. Metrics, log events and traces are independent signals, each with its own enable switch and exporter, so an application turns on only those it needs. Traces are in beta and additionally require `CLAUDE_CODE_ENHANCED_TELEMETRY_BETA=1`.